**What has to be filled in before an environment can be created?**

Every session in the Claude Managed Agents beta (`managed-agents-2026-04-01` header) needs an `environment_id`, so an environment comes first. The request that creates one marks a single string as required, and that string is `name`. A developer may skip `description`. Hosting, network access and packages are grouped under `config`, while key-value pairs go in `metadata`. This is the outline of the CreateEnvironment body, where `|` separates the alternative values:

```json
{
  "name": "...",
  "description": "...",
  "config": {
    "type": "cloud | self_hosted",
    "networking": { "type": "unrestricted | limited" },
    "packages": { }
  },
  "metadata": { "key": "value" }
}
```